**Advice column: "My Claude Opus 5 agent describes every move"**

*I gave Claude Opus 5 a feature to build, a waitlist for our event booking site that touches several files. My terminal filled with announcements of what it planned to do next. Should I split the job into small requests so that I get less text at once?*

Keep the job whole. Multifile features, larger refactors and end-to-end feature work are where Claude Opus 5 is strongest, and it performs best when it receives the complete task specification at the start and is left to run. It finishes the implementation instead of leaving stubs or placeholders.

The announcements are a known tendency. Claude Opus 5 narrates readily during agentic work, and its per-message output in those sessions is often longer than that of earlier models. Its ordinary user-facing replies also default to greater length than those of prior Opus models. State how often it should speak and in what shape:

```text
Before your first tool call, say in one sentence what you're about to do. While working, give a brief update only when you find something important or change direction. When you finish, lead with the outcome: your first sentence should answer "what happened" or "what did you find," with supporting detail after it for readers who want it.
```

*My colleague wants the opposite: a note after each stage, in our team's style.*

The same lever moves the other way. Your colleague should describe explicitly what an update looks like and include a few samples, such as "Waitlist table added; next is the signup form." With Claude Opus 5, showing the wanted style tends to be more effective than writing instructions about what not to do.